**Editor's corrections to a draft wiki entry on Agent Skills**

A colleague drafted an internal wiki entry on Agent Skills, the packages of instructions and resources that Claude loads when a request calls for them. Four sentences needed fixing before publication.

*Draft: "Anthropic ships ready-made Skills for Word and PDF only."*
The pre-built Skills cover four common document formats: PowerPoint, Excel, Word and PDF. They can be used on claude.ai, through the Claude API and on some cloud platforms. Keep the word "some" in the final text.

*Draft: "In Managed Agents, a Skill has to be attached to the agent."*
Attaching is one of two routes. A skill can go in the agent's `skills` array, or it can be loaded from a GitHub repository that is mounted on the session.

*Draft: "Skills need a 5-series model."*
Six 4-series model IDs support Agent Skills. On the Opus side they are `claude-opus-4-8`, `claude-opus-4-7`, `claude-opus-4-6` and `claude-opus-4-5-20251101`. The other two are `claude-sonnet-4-6` and `claude-haiku-4-5-20251001`. Copy the IDs exactly, because two of them end in a date suffix and four do not.

*Draft: "The feature is experimental but covered by ZDR."*
Both halves are wrong. The status of Agent Skills is stable. The feature is not eligible for zero data retention (ZDR), and Skill data is retained according to standard policy.

*Replacement paragraph:* "Agent Skills are a stable feature without ZDR eligibility. Anthropic supplies Skills for PowerPoint, Excel, Word and PDF. Managed Agents takes skills from the agent's `skills` array or from a session-mounted GitHub repository. Supported models include several from the 4 series, such as `claude-sonnet-4-6`."